**Q: I added a plugin that comes with its own remote MCP server. I thought Chat in Claude Desktop on third-party (3P) only worked with servers an admin provisions. Can Claude use mine?**

A: Yes, Chat isn't limited to the servers an administrator provisions through `managedMcpServers`. Claude can use a remote MCP server that is bundled in a marketplace plugin or in a user-added plugin like yours. Two conditions apply. The conversation has to be one that loads the plugin, since the server is available only there. And if the server requires OAuth sign-in, you need to sign in first before Claude can use it in the conversation.